**Q: The Auth tab in the Inspector TUI lists my token's issuer and audience. Does that mean it validated the token?**

No. The MCP Inspector TUI's Auth tab decodes the access token's claims for display, but it does not verify the signature. You see the issuer, audience, subject, scopes, issued-at time, and expiry relative to now. For an opaque token, whose contents can't be decoded that way, the tab shows the `scope` and `expires_in` values from the token response.

The OAuth fields match those in the web client's Connection Info. Before any authorization has happened, the tab says there is no OAuth information yet. It covers the selected HTTP or SSE server and opens with `a`.